StackHawk HawkScan, a plugin for Claude Code, also acts on the output of a HawkScan DAST (dynamic application security testing) scan. Its Claude marketplace listing states that it "transforms security findings into prioritized fix tasks for your coding agent." The findings that HawkScan reports therefore become tasks with a priority, addressed to the coding agent that the user works with.